One of Kwame's clients wants terms that differ from his usual positions, and he worries that the exception will either be forgotten or creep into other clients' work. The `matter.md` template in the matter-workspace skill of the privacy-legal plugin, part of Anthropic's claude-for-legal repository, has two sections for this.

"Key facts" takes 2–5 sentences: what the matter is about, who the stakeholders are, what's at stake, and what makes it different from the default playbook.

"Matter-specific overrides" records any deviation from the practice-level playbook that applies to this matter and only this matter. The template's examples cover a liability cap, tone and governing law:

```markdown
- [e.g., "LoL cap: client requires 24 months, not house standard 12."]
- [e.g., "Tone: relationship-preserving — counterparty is a strategic partner."]
- [e.g., "Governing law: must be English law, not Delaware."]
```